**A destroyed version or a blocked grant on a Google Cloud key**

Two different situations produce the same failed check for a customer-managed encryption key (CMEK) held in Google Cloud KMS. In the first, someone disabled or destroyed a key version, whereas Anthropic's verification needs the key's primary version enabled. In the second, Anthropic's service account could not be granted access because an organization policy stopped the grant. That policy is domain restricted sharing, and adding an exception to it is the fix.